**Test plan review: an integration suite that runs inside a `limited` sandbox**

*Submitted plan.* The suite exercises Claude Managed Agents (beta, `managed-agents-2026-04-01`) from within a `limited` cloud sandbox, using a key from the session's organization. It has four phases: setup, run, assertions and teardown. All phases currently pass.

*On the passing result.* Passing is not evidence that the plan is safe. Before December 14, 2026, only a few errors are active, and the rest roll out to sandboxes in stages from that date. Restricted calls should be moved even while they succeed.

*Setup: move it.* Creating or updating agents, sessions, environments or deployments will return 400 with this key. Adding a fixture file to a session and rotating a repository's token will also return 400. Switching to another organization's key does not help, since those calls then return 400 or 403.

*Run: move it.* Running a deployment and unpausing one follow the same pattern: 400 here, 400 or 403 with another organization's key.

*Assertions: unaffected with this key.* Reading agents, sessions, environments, deployments, vaults and vault credentials is outside the sandbox errors for the session's organization. If someone swaps in another organization's key, those reads will return 403, as will reads of memory stores, memories and memory versions, and archiving of vaults or credentials.

*Teardown: unaffected with this key.* The suite may archive agents, sessions, environments or deployments, delete sessions or environments, and read or delete session resources. Archiving or deleting vaults and credentials is not blocked either, but the suite must not do so in order to recreate them for the next run, because the creation can fail from the sandbox with any key.